Six categories and four statuses classify the open work in an international hiring project run through Anthropic's claude-for-legal employment-legal plugin. The kind of work is structure, tax, finance, hr, outside-counsel or compliance. Its progress is open, in-progress, done or blocked. These values fill the `category` and `status` fields of each entry under `open_items` in the YAML expansion tracker that the international-expansion skill has Claude write.